**Q: Layout of the morning-plant-pulse short Operations page, top to bottom?**

The short Operations page, the per-day HTML file from the morning-plant-pulse skill in the Claude for Manufacturing plugin, has nine parts in a fixed order:

1. Header
2. Safety
3. Freshness line
4. Today's decisions
5. Exceptions, covering the whole data window, one card each
6. Day / Week / Month
7. What this report can't show yet, with exactly three items
8. Data problems
9. Footer

Safety always appears and sits above the freshness line. Data problems is collapsed and is the last part before the footer.